`call_tool`, the developer-written function that executes custom tools in the Python reference custom tool loop for Claude Managed Agents, may be invoked twice for the same call. If the process dies while a tool is running, the restarted loop runs that tool again. Each custom tool therefore has to be safe to repeat, so that a second execution after a crash does no harm.